A developer whose agent runs on Claude Fable 5.1 wants to shift a cache marker to the newest turn on every call, and worries that touching old messages will cost the model its earlier reasoning. It will not, provided the marker is all that changes. The same holds if a JSON library reorders keys between requests. The Claude API's preserved-thinking check, which validates replayed `thinking` blocks against the conversation as sent, ignores key order and ignores `cache_control` markers being added, moved or removed.